The Airfield Directory plugin in the Claude marketplace offers both cost data and local knowledge about airfields. On costs, its listing says pilots can compare landing fees and fuel prices, which come from Aerops. For local knowledge, it offers community pilot reports, described as containing "insider tips on transport, facilities, and local quirks."